**Side by side: the two descriptions of `user_profile_already_linked`**

In Claude Platform OAuth linked billing (beta), `auth.claude.com` returns errors while a customer is being linked, and the Claude API returns them while a customer is being billed. `user_profile_already_linked` is a linking error, so it arrives on the redirect URI or from the code exchange, and the attempt created no connection, the record tying the customer's Claude organization to one of the app's user profiles. Its two variants call for different work.

| | Organization side | Profile side |
| --- | --- | --- |
| `error_description` starts | `This organization already has an active connection` | `This user profile already has an active connection` |
| Meaning | The organization is connected through another of your profiles | The profile you sent is connected to another organization |
| First move | Search platform.claude.com/customers/user-profiles for another profile of this customer showing **Linked** | Ask the customer whether they want to move |
| Why the customer is consulted | Anthropic doesn't show which organization a profile is linked to, so the customer confirms it is theirs | Unlinking stops billing this profile's customer |

**Outcomes on the organization side.** With a linked profile found, bill through it, or unlink it and have the customer approve again with the refused profile. With none found, the person might have picked an organization that belongs to another of your customers; send them to approve again and ask them to check their selection.

**Outcomes on the profile side.** The person might simply be signed in to an account that can't approve for the linked organization. A customer who stays keeps the connection, and any approval still needed comes from someone with the Admin or Billing role in the linked organization, using the same profile. A customer who wants to switch is moved to another organization.